Ending the run is the correct response when a request in a scheduled Security posture read still fails after the Compliance API's error-handling retries. The next run against the Activity Feed reads its whole look-back window again, which takes in what the failed run did not reach. For the frequent runs that window is 4 hours. If runs fail or stop for longer than 4 hours, the next daily re-read, which looks back 15 days, reads the activities they missed.